**Q: My trial aims to show that a new device is no worse than the control. Can the sample size script in Anthropic's clinical-trial-protocol skill handle that?**

No. That is a non-inferiority design, and Step 4 (Clinical Protocol Operations and Statistics) of the clinical-trial-protocol skill, in the anthropics/life-sciences GitHub repository, tells Claude not to run `scripts/sample_size_calculator.py` for it. The calculator has no option for a non-inferiority margin, so it cannot size these trials. The rule applies wherever the design comes from: Section 4 (Study Design) of the protocol, or your own answer when Claude asks you to choose between superiority and non-inferiority. Either one naming non-inferiority means the calculator is not run.